**`inputSchema` in the MCP TypeScript SDK**

`inputSchema` is the part of a tool definition that tells an MCP client, such as Claude, what inputs the tool takes. In the MCP TypeScript SDK (also usable from JavaScript) it is an object of `zod` fields, each giving an input's type, range and default. For the `roll_dice` tool in Anthropic's MCP server quickstart, `sides` is a whole number from 2 to 100, and `count` is optional with a default of 1.

```js
import { z } from 'zod';

inputSchema: {
  sides: z.number().int().min(2).max(100).describe('Number of sides per die (2-100)'),
  count: z.number().int().min(1).max(10).default(1).describe('How many dice to roll (1-10)'),
},
```